**How do I pick out only the toolset and MCP calls that are waiting on me? And must I send a tool result for them?** *Claude Managed Agents beta, C#.*

Read each stream event's evaluated permission as a string, then guard the `case` on `"ask"`. Toolset calls arrive as `BetaManagedAgentsAgentToolUseEvent` and MCP calls as `BetaManagedAgentsAgentMcpToolUseEvent`. For both kinds you send no result. Your one reply is an allow-or-deny confirmation for `call.ID`.

```csharp
string? permission = e.EvaluatedPermission?.Raw();
switch (e.Value)
{
    case BetaManagedAgentsAgentToolUseEvent call when permission == "ask":
        await Confirm(call.ID, Approve(call.Name, call.Input));
        break;
    case BetaManagedAgentsAgentMcpToolUseEvent call when permission == "ask":
        await Confirm(call.ID, Approve($"{call.McpServerName}/{call.Name}", call.Input));
        break;
}
```

`Approve` is your own decision function, and `Confirm` is your helper that sends a `BetaManagedAgentsUserToolConfirmationEventParams`. Deny when nobody is watching the run, and never allow every paused call.